Counting diagnostic log records on a custom OpenTelemetry collector will not give the number of failed tool calls in Claude for M365. Suppose a user declines a change Claude proposed in Word, a policy blocks a tool, or a slide worker's tool call fails in PowerPoint. The first two are failures the add-in expects, and some policy refusals do get a separate record of their own. None of the three cases, however, sends the record whose body is `tool_execution_failed`.